Every month end, Kenji, a senior general ledger accountant, spends late nights comparing balances, pairing up transactions and rolling subsidiary figures into one set of results. He wants to know which of those chores software could take on.

All three appear on BlackLine's Claude Marketplace listing under "Accelerate the financial close." According to the listing, BlackLine automates reconciliations, transaction matching, consolidation and other record-to-report activities. Record-to-report is the listing's umbrella term for this group of close tasks.

BlackLine gives three goals for the automation: reducing manual effort, resolving exceptions faster and improving financial accuracy. Kenji's balance comparisons are reconciliations, his pairing work is transaction matching, and his roll-up is consolidation, so each has a named counterpart in BlackLine's description. When he raises the Claude-powered platform with his controller, he can present these benefits as BlackLine's claims.